**One search result per paragraph, or is there a better way?**

*To get precise citations from the Claude API, I've been turning each paragraph of a manual into its own `search_result` block, thinking each result holds a single string. Necessary?*

It isn't. The `content` field is an array, so a single result can carry several text blocks. Breaking long material into logical blocks gives Claude finer citation boundaries:

```json
{
  "type": "search_result",
  "source": "https://docs.company.com/manual",
  "title": "Setup Manual",
  "content": [
    { "type": "text", "text": "Installation: run the installer." },
    { "type": "text", "text": "Upgrades: back up settings first." }
  ],
  "citations": { "enabled": true }
}
```

A citation to the upgrades block has `start_block_index` 1 and `end_block_index` 2, and its `cited_text` contains exactly that block's text. With everything in one block, each citation returns the full text.